**In our pipeline, we only want to start a browser if a tool has a UI. I figured we'd have to call the tool to find out. Is there a way that doesn't run it?**

You don't have to call it. The MCP Inspector CLI's `--app-info` flag reports whether a tool ships an MCP App UI, including its `ui://` resource, CSP and permissions, without invoking the tool. Your pipeline can therefore decide on the browser first.

```bash
mcp-inspector --cli <server> --method tools/call --tool-name my_tool --app-info
# {"hasApp":true,"toolName":"my_tool","resourceUri":"ui://...","csp":{...},"permissions":{...}}
```

The method is `tools/call`, yet nothing gets called; you receive one JSON line for that tool. `<server>` is your server command, URL or config selection.